**`injectHosts` for AWS STS and IAM calls**

Adding an STS or IAM host to the `injectHosts` list on an access key ID's `sandbox.credentials.envVars` entry lets commands in Claude Code's Bash sandbox make STS and IAM calls beyond `GetCallerIdentity`. Otherwise the sandbox signs only `GetCallerIdentity` for these AWS services, because other calls can return credentials it cannot mask. Use the host named in the sandbox network proxy's message. The list replaces the default of every allowed host, so include other needed hosts such as `*.amazonaws.com`. If managed settings mask the access key ID, an admin adds the host.